A freelance designer joined a studio and brought her own laptop. Weeks earlier she had opened Claude Desktop 3.1623.1, followed the link to **Use your Claude API account**, and entered her own API key. The studio's IT lead is about to push a company profile to the laptop and wonders whether he must first clear out her old setup by hand.

He doesn't have to. When an MDM profile, a registry policy or the root-owned configuration file on Linux manages the Claude Desktop configuration, the app ignores any configuration that an earlier Claude API account sign-in saved. The profile takes effect at the app's next launch. To confirm that it manages the device, he opens **Developer > Configure Third-Party Inference…** and checks that the window is read-only. If it is still editable, the profile doesn't manage the configuration, for example because it sets only app-behavior keys.